# Reference: when Claude Code asks before publishing an artifact

Publishing an artifact, the interactive page that Claude Code puts on claude.ai from a session, does not always raise a permission prompt. Depending on your permission mode, a new artifact that Claude publishes in answer to a prompt you typed can go straight through.

Certain situations are different. In every mode other than `bypassPermissions`, they require your approval, or in auto mode the classifier's review. The cases below are examples and not a complete list.

**Plan mode.** While the session is in plan mode, Claude Code asks before the first publish of each artifact.

**Scheduled turns.** When the turn was started by a session-scoped scheduled task firing in your session, and not by something you typed, Claude Code likewise asks before each artifact's first publish.

**Runtime capabilities.** A publish can declare capabilities that the page uses when it runs, such as connector calls or file downloads. Claude Code asks before that publish.

**Public artifacts.** After you share an artifact publicly, Claude Code asks at least once per conversation before changing it. It also asks before every reply to a comment on that artifact.

These cases differ in how often the prompt appears:

| Situation | Frequency of the prompt |
| :- | :- |
| Plan mode | First publish of each artifact |
| Session-scoped scheduled task | First publish of each artifact |
| Declared runtime capabilities | The publish that declares them |
| Changing a public artifact | At least once per conversation |
| Replying to a comment on a public artifact | Each reply |